**Q: How do I make a Claude Approvals org rule apply on top of whatever each repo requires?**

Mark the rule `nested: inherit` in the organization policy, the `.claude/approvals.yml` file in your config repository. A pull request then has to meet the organization's rule and the repository's own rules, so neither side replaces the other. Left at the default, `overwrite`, the organization's rule would give way to any repository rule with a `verdict` that applies to the file.

This rule asks for someone from `acme/security` who isn't a known author, in addition to what the repository's policy file asks for:

```yaml
  - purpose: "A change to the review rules takes someone from security."
    paths: ["org:**/.claude/**", "org:**/REVIEW.md", "!org:sandbox/**"]
    nested: inherit
    verdict: { claude: comments, seats: [{ count: 1, from: [acme/security, "!pr/authors"] }] }
```